**Files past their expiry in the Claude Files API**

Once the moment given in a file's `expires_at` field has gone by, the Claude Files API no longer makes that file's content available. The response in this case has HTTP status 404. Its error code names the cause directly: `error_code: "file_expired"`.